**My AWS account only has a couple of models on Bedrock's Mantle endpoint. How do I route those there through the Claude apps gateway and send everything else to regular Bedrock?**

List a `mantle` upstream first and a `bedrock` upstream behind it in `gateway.yaml`:

```yaml
upstreams:
  - provider: mantle
    region: us-east-1
    models: [claude-opus-4-7, claude-haiku-4-5]   # required
    auth: {}                           # AWS default credential chain
  - provider: bedrock
    region: us-east-1
    auth: {}
```

The `models` field is mandatory on a `mantle` upstream. Fill it with the models your account has been granted on Mantle, using the names clients send. Only those go to Mantle; any other model skips to the next upstream, here Amazon Bedrock. Every gateway replica needs Claude Code v2.1.283 or later, and the gateway refuses to start if any `bedrock` upstream sets `guardrail` alongside a `mantle` upstream.